**Besides token counts, there's a `service_tier` field inside `usage` on my Claude Messages API responses. Is it echoing what I sent?**

It reports the outcome rather than your request setting. The `service_tier` field in `usage` names the service tier that was assigned to the request, next to the four token counts:

```json
{
  "usage": {
    "input_tokens": 410,
    "cache_creation_input_tokens": 0,
    "cache_read_input_tokens": 0,
    "output_tokens": 585,
    "service_tier": "priority"
  }
}
```

A request sent with `service_tier` set to `"auto"` can come back with `"priority"`, as shown, meaning that it was assigned Priority Tier. That tier is limited to organizations with an existing capacity commitment, and service tiers are legacy.